**Decision guide: calling Informatica Data Exploration directly or running a whole plan**

The Informatica Data Exploration plugin, an MCP (Model Context Protocol) server for AI agents working in Informatica's IDMC, sits one layer below the planner MCP. Its Claude marketplace listing gives the reason this placement matters: callers who already know they want to explore data, rather than run a whole plan, can invoke discovery directly.

**Start by asking whether the goal is already settled.** When a caller knows that the job is to explore data, the Informatica Data Exploration server is the direct route to discovery. When the caller instead wants to run a whole plan, that is the other case, and the planner MCP is the layer above this server.

**Next, check that the need matches what the server reaches.** The listing names three things that AI agents can access directly across IDMC:

- the contents of datasets
- column-level insights
- golden-record queries in MDM (master data management)

A caller who wants to look at what a dataset holds, learn about particular columns, or query golden records has a need that falls inside this scope.

**Finally, know the tool names.** The server provides four tools, and an agent invoking discovery directly works through them:

```
data_explore
get_skill_execution_updates
master_data_explore
request_upload_url
```